SendMessage, which delivers messages to agents in Claude Code, changed in version 2.1.317 for messages sent to a background agent that is still running. Such a message now arrives earlier. To make that happen, the command the agent is running is moved to the background, and the command is not stopped.